**Q: I have a few preferences for how Claude Code works with me that my teammates don't share. I'd rather not commit them to our `CLAUDE.md`. Where do they go?**

Put them in `CLAUDE.local.md`. That file is the place for personal preferences in Claude Code, as opposed to `CLAUDE.md`, which holds project knowledge such as test commands and team decisions.

Keeping it out of the repo is a step you take yourself. Add the file name to `.gitignore`:

```text
CLAUDE.local.md
```

One side effect matters if your repo relies on an `AGENTS.md`. Claude reads that file only until you add a `CLAUDE.md` or `CLAUDE.local.md`, so in that case import `AGENTS.md` into your new file to have Claude read both.